The Equity Research Initiation Report Template, a file in the initiating-coverage skill of Anthropic's anthropics/financial-services repository, sets an order of work for charts. Claude is to generate 20-30+ chart images in Python, using matplotlib or plotly, before it creates the Word document. The generated PNG/JPG files are then inserted into the Word document at appropriate locations, embedded within the text sections. The template lists both steps under its critical requirements.